`issuer_url` is the issuer address registered with Anthropic for Workload Identity Federation, and the `iss` claim of each incoming JWT must equal it exactly. Any byte-level difference, such as a different scheme or an extra trailing slash, makes the token exchange fail with `401 authentication_error`. This shell command prints the claim from the token in `$JWT` for comparison:

```bash
jq -rR 'split(".")[1] | gsub("-";"+") | gsub("_";"/") | @base64d | fromjson | .iss' <<< "$JWT"
```